**Do all Claude models share the same structured outputs quirks?**

*A colleague says a schema is a schema, so the model generation never matters when debugging. I've seen an enum come back as "High" where we defined "high". Who's right?*

The generation can matter. Some causes of structured outputs problems differ on Claude 5.5 and earlier models, and enum values with different capitalization are one example. Your "High" versus "high" mismatch is that kind of problem, so find out which model served the request and whether it's Claude 5.5 or earlier.

Schema complexity is another place where the advice depends on the generation. On Claude 5.5 and earlier models, reducing optional parameters is an additional step for a schema that is too complex to compile.